**LLM grading and verification scripts for Agent Skill evals**

LLM grading is the simplest way to score an Agent Skill eval: give an LLM the run's outputs and its assertions (the verifiable statements about the output) and ask it to evaluate each one. A verification script is the better choice for assertions that code can check, such as valid JSON, a correct row count, or a file that exists with the expected dimensions. Scripts are more reliable than LLM judgment for mechanical checks, and they can be reused across iterations.